At an engineering-led startup, Felix keeps reconciling dates between the ticket tracker and the commit history to work out which version of a spec came first. His developers already produce `spec.md` and `plan.md` with Claude Code and live in the repository all day.

Claude Academy's AI-native SDLC playbook describes a configuration for this called the repo as the source of truth. The Markdown artifacts are the authoritative record, and the legacy system (the existing tracker or tool) references files within commits. The playbook notes that this can be one of the cleanest configurations for engineering-led organizations, because all records live in one tool with one timestamp authority. Felix declares the committed Markdown files authoritative and has each ticket point to the file in its commit. The choice is made per artifact, so another artifact can keep a different system as its authority.